The `*_not_found_error` values of `paused_reason.error.type` explain why a Claude Managed Agents deployment (beta API) was auto-paused after a failed scheduled run. A deployment binds an agent to an environment, credentials and other inputs, and each value points to one that no longer exists:

- `environment_not_found_error`: the deployment's environment.
- `vault_not_found_error`: a vault the deployment references.
- `file_not_found_error`: a file resource the deployment references.
- `skill_not_found_error`: a skill referenced by the deployment's agent.
- `session_resource_not_found_error`: a referenced resource whose kind was not reported.